An engineer writing the on-call runbook for an airline crew-rostering assistant needs the list of hops between Claude and the internal roster MCP server, so that responders can check them in order.

With MCP tunnels on Claude Platform, in research preview, cloudflared (the connector in the airline's network) has already opened a connection outward and keeps it open. A request then travels this way:

1. Anthropic's back end sends it over outer mTLS to the tunnel edge, on Cloudflare's network.
2. The edge carries it over the open connection to cloudflared.
3. cloudflared passes it to the proxy, Anthropic's routing container.
4. The proxy routes it by hostname to the upstream MCP server, here the roster server.

The response returns along the same path in reverse order.